**EFS linking and the Cyber Verification Program**

*Our security team plans to apply to Anthropic's Cyber Verification Program. Separately, I'm about to link our staff's Claude organization to our customer-traffic one for Enterprise Frontier Safeguards. Unrelated, right?*

They can interact. Linking an internal organization (the one for staff use of Claude) for Enterprise Frontier Safeguards (EFS, in beta) can rule out some Cyber Verification Program access levels. Because you plan to apply for one, ask your Anthropic account team before you link. The order matters here, as the link between the two organizations can't be undone. The program itself is described at https://support.claude.com/en/articles/14604842.